`onLocalRecordingPrivilegeRequested(IRequestLocalRecordingPrivilegeHandler* handler)` is the Zoom Meeting SDK callback a host gets when someone requests the local recording privilege. The handler identifies the requester with `GetRequesterId()` and answers with `GrantLocalRecordingPrivilege()` or `DenyLocalRecordingPrivilege()`. The Windows example in the partner-built Zoom plugin prints the requester's ID and leaves both answers commented out for the developer's own logic.

```cpp
if (handler) {
    std::cout << "Recording privilege requested by user: " 
              << handler->GetRequesterId() << std::endl;
    // handler->GrantLocalRecordingPrivilege();
    // handler->DenyLocalRecordingPrivilege();
}
```